**I figured every piece of Anthropic's Python support prompt for Claude got wrapped in `<static_context>`, so I wrapped my rules and samples too. Does that match the original?**

It doesn't. The Acme Insurance example reserves `<static_context>...</static_context>` for company and product knowledge, such as `STATIC_CAR_INSURANCE` and `STATIC_ELECTRIC_CAR_INSURANCE`. The other two parts are marked differently. Sample conversations in `EXAMPLES` sit in numbered tags like `<example 1>`, and `ADDITIONAL_GUARDRAILS` has no tags at all: it is a numbered list under an introductory line. Abbreviated, the three styles look like this:

```python
STATIC_CAR_INSURANCE = """
<static_context>
Car Insurance Coverage:
...
</static_context>
"""

EXAMPLES = """
<example 1>
H: ...

A: ...
</example 1>
"""

ADDITIONAL_GUARDRAILS = """Please adhere to the following guardrails:
1. Only provide information about insurance types listed in our offerings.
"""
```

To match the original, take the `<static_context>` tags off your samples and rules.